**I run a sales team. Does the HubSpot integration for Claude do anything for pipeline work, or is it mainly a marketing thing?**

It covers sales pipeline work directly. According to its listing in the Claude marketplace, the HubSpot integration lets users forecast pipeline, qualify leads and update deal stages "in seconds." That speed is the listing's own claim. Deals are among the HubSpot records the integration can search and update without leaving Claude, and the listing names pipeline reviews and pre-call prep among its uses. Marketing is covered as well, since the integration analyzes campaign performance across emails, landing pages and blog posts.